**Q: Noise floor on my Claude app eval is too wide. What shrinks it?**

More reps or more cases. A rep is one repeat run of an eval case, and the noise floor is the amount your score varies between runs when the app hasn't changed. While hill-climbing (change the app, rerun the eval, keep or revert), any effect smaller than that floor is decided largely by chance.

Making the patch larger does nothing to the floor. When no single failure behavior costs enough score to clear it, treat the loop as stalled, categorize the failures, and offer extra reps or cases in that round's status message. Present it as an offer, because neither the eval set nor the budget changes mid-loop without going back to the user.